**Annotated listing: the cloudflared service and its neighbors in an MCP tunnel stack**

Below is the `cloudflared` service from the reference `docker-compose.yaml` for MCP tunnels on Claude Platform, a research preview. cloudflared holds the tunnel token and passes incoming requests to `mcp-proxy`, the proxy that routes them to MCP servers.

```yaml
cloudflared:
  image: cloudflare/cloudflared@sha256:0e56c13c7058fcef9c4f0e7d83372f82330548dbf8f8b366f3d8b506526d93b2
  command: tunnel --no-autoupdate run --url http://localhost:8080
  environment:
    - TUNNEL_TOKEN
  network_mode: "service:mcp-proxy"
  restart: unless-stopped
  user: "65532:65532"
  read_only: true
  security_opt:
    - no-new-privileges:true
  cap_drop:
    - ALL
  stop_grace_period: 30s
  logging:
    options:
      max-size: "10m"
      max-file: "3"
```

**Image.** A SHA-256 digest pins it, and the proxy image is pinned the same way.

**Command and network.** Port 8080 matches `listen_addr: ":8080"` in the proxy config, which the `mcp-proxy` container receives read-only at `/etc/mcp-gateway/config.yaml`, alongside `./data` read-only at `/data`. The address can say `localhost` because `network_mode` joins cloudflared to the proxy's network namespace. In the manual install, `--url` cannot be left out: no ingress rules are pushed there, and every request would get a 503.

**Hardening.** The container has a non-root user, a read-only filesystem, no Linux capabilities and no privilege escalation. `mcp-proxy` repeats these settings, as well as the restart policy, the 30-second stop grace period and the log rotation limits.

**Optional test neighbor.** A `hello-mcp` service can be appended to run the sample MCP server. It starts from `python:3.13-slim` with `working_dir: /app`, mounts `./hello_server.py:/app/hello_server.py:ro`, and runs `sh -c "pip install --quiet mcp && python hello_server.py"`. The proxy route `echo: http://hello-mcp:9000` points at it.

This compose file is one reference approach, and adapting it to your organization's security requirements is your responsibility.